Tomasz, a systems administrator at an insurance software firm, is writing a memo about why supporting Claude Code on Google Cloud has taken so much of his time. He wants to know whether his list of chores was unusual.

By Anthropic's own account, it was typical. When Anthropic introduced the Claude apps gateway on June 29, 2026, it said that running Claude Code on Amazon Bedrock or Google Cloud had previously meant three jobs: provisioning a cloud credential per developer, manually pushing settings to every laptop, and standing up separate tooling to see per-developer spend.

The gateway, a self-hosted control plane for Claude Code, addresses each job. It holds the upstream credential itself, it delivers managed settings to clients at sign-in, and it reports per-user usage to a collector the organization operates.